Overhead is the deciding factor between two levels of vision support for Claude Fable 5.1. The full benefit requires an agent setup with a container that stores raw images or videos along with libraries such as PIL and OpenCV. When that is too much to run, there is a smaller step that still improves work on complex visuals, though it is not the full-benefit setup: offer the model an image-cropping tool alone.